Organization setup is the first prerequisite for a Claude Console user on an individual account who wants to manage an IP allowlist with the Admin API (beta). The API works with a credential for the organization whose list is being managed, so the organization has to exist beforehand. After setting one up, the user can read the list with an Admin API credential and replace it with an access token.